A bike-rental company's support agent has a custom tool for checking dock availability. A staff member approves the lookup, yet the session keeps waiting and no availability figure arrives. The developer had treated approval as the last step. In Claude Managed Agents (beta header `managed-agents-2026-04-01`), answering `allow` to a paused `agent.custom_tool_use` event does not execute the tool. A custom tool's allowed call is still the client's to run, and the output goes back as a `user.custom_tool_result` event.

Both replies are POSTed to `/v1/sessions/$SESSION_ID/events`. The confirmation comes first:

```json
{"events": [{"type": "user.tool_confirmation", "tool_use_id": "sevt_abc123", "result": "allow"}]}
```

The company's code then performs the lookup and sends the output:

```json
{"events": [{"type": "user.custom_tool_result", "custom_tool_use_id": "sevt_abc123", "content": [{"type": "text", "text": "4 bikes at the harbor dock."}]}]}
```